Copying scores into a slide after each experiment has become a chore for the developer of a crossword-clue generator. She wants a browsable page that refreshes whenever she tries a new prompt.

Hill-climbing with the claude-api skill (`/claude-api hillclimb`) includes one. Every round, alongside the status table, the HTML report is regenerated by running a report builder on the flow directory, `.claude/hillclimb/<flow>/`, with either `node` or `bun`:

```
node <skill base directory>/shared/evals/report/build-report.mjs .claude/hillclimb/<flow>/
```

When that full viewer isn't on disk, `build-report-lite.mjs` in the same folder takes its place.

Timing is the one constraint. The builder runs after the round's eval runner has exited. While the runner is still appending results, the newest variant's row would reflect only the clues scored so far, and that page shouldn't be published.